Where your infrastructure team runs containers decides how it installs the tunnel that links private Model Context Protocol (MCP) servers to claude.ai on Claude Enterprise. One such deployment of the MCP tunnel stack, in a cluster or on a host, is called an install, and it typically consists of `tunnel-client`, `mcp-proxy` and `setup`. A team with a Kubernetes cluster uses Helm, while a team with a Linux host uses Docker Compose.